**Async tools: a choice made per call (Claude Messages API)**

Async tools have no marker in the tool definition. For each call, your application decides whether to answer with a running result (`status: "running"`) and send the output later. Three policies are possible examples: answer every call of a slow tool as running, do so only if the tool hasn't finished after a few seconds, or let Claude choose through a tool input that you define, such as `run_in_background`. A call with that input could look like this:

```json
{ "type": "tool_use", "id": "toolu_01", "name": "run_tests", "input": { "run_in_background": true } }
```